**Skipping pagination when the file IDs are already known**

Paging through every upload is unnecessary when only 60 specific files in the Claude Files API are of interest. A single list request can name them all, since as many as 100 file IDs fit in one request. The answer arrives on one page with `next_page` set to `null`, and `limit` and `page` must be left off because neither is allowed alongside the IDs. The IDs are passed as `ids[]` query parameters. Any ID that doesn't resolve to a file in the workspace is silently omitted from `data`.